One unchecked box remains on a news-digest publisher's migration list, and the engineer is tempted to call it cosmetic. Her self-hosted Claude Managed Agents sandboxes on Google Kubernetes Engine (GKE) now use the Agent Sandbox add-on's `v1beta1` API.

The final step updates owner references, the metadata that names an object's owner, so that deleted sandboxes don't leave volumes and Secrets behind. In each environment's namespace, it finds PVCs, Secrets, pods and Services whose first owner reference still says `v1alpha1` and rewrites it:

```bash
for object in $(kubectl -n cma get pvc,secrets,pods,services -o jsonpath='{range .items[?(@.metadata.ownerReferences[0].apiVersion=="agents.x-k8s.io/v1alpha1")]}{.kind}/{.metadata.name} {end}'); do
  kubectl -n cma patch "$object" --type=json -p '[{"op":"replace","path":"/metadata/ownerReferences/0/apiVersion","value":"agents.x-k8s.io/v1beta1"}]'
done
```

If an admission policy refuses the Secret edits, she omits `secrets,` from the loop. Whenever a sandbox from before the move is deleted, she must then delete the Secrets whose names start with `<sandbox-name>-nonce`, or its session can't get a new sandbox.